**Writing down a team's house rules so an agent can use them**

Priya leads a backend team, and her coding rules are scattered across chat messages. She wants them in one file that a coding agent can apply, and she would like to see how such a file begins.

The GitHub repository anthropics/terraform-provider-anthropic has a sample. In its `examples/managed-agents/coding-agent` directory, the `backend-conventions` skill is a `SKILL.md` file that opens with YAML frontmatter, a block of fields between `---` lines:

```yaml
---
name: backend-conventions
description: House rules for the backend monorepo — apply them to every change and review.
---
```

The `name` field identifies the skill. The `description` states what it holds, which is house rules for the backend monorepo, and when they apply, which is every change and review. Priya can copy this shape and list her own rules below the frontmatter, as the sample does.